Scored-in zeros are infrastructure failures that an eval harness records as a score of zero instead of raising an error. When hill-climbing a Claude-powered app, they can be recognized by infra markers in the transcript: retries exhausted, stall ceilings, or empty outputs. Such cases belong in the harness / infra root-cause bucket alongside cases that errored outright. The rule for handling them should be decided before scores are compared.